**The Agent SDK issue trackers on GitHub**

The `anthropics/claude-agent-sdk-typescript` and `anthropics/claude-agent-sdk-python` repositories on GitHub hold the issue trackers for the TypeScript and Python Claude Agent SDKs. For an error that the Agent SDK troubleshooting guidance doesn't cover, check the open issues there or file a new one. A report should include the full error text and your SDK version. The issue lists are at https://github.com/anthropics/claude-agent-sdk-typescript/issues and https://github.com/anthropics/claude-agent-sdk-python/issues.